A data analyst named Tom works on a laptop where he has never set up Node.js, and he would rather not start now just to get library documentation into his Claude prompts. He wonders whether a documentation tool will make him run a local server.

The Context7 plugin from the Claude marketplace does not. It connects to Context7's hosted remote MCP server, which Context7 runs at this address:

```
https://mcp.context7.com/mcp
```

Because the server is hosted remotely, no local Node.js or npx is required on Tom's machine. The one step asked of him is to authenticate with Context7 when he is prompted to do so. Once connected, the plugin can pull version-specific documentation and code examples from source repositories into the model's context.